"Claude Tag" and "Claude Tag API" name two related things. Claude Tag is Claude working as a teammate in Slack: a person mentions Claude in a channel, and Claude answers in the thread. The Claude Tag API, a beta available only to Claude Enterprise organizations, lets an organization's own systems configure and audit those channels, so that nobody does the work by hand. A typical case is a company that opens a channel per project and needs different instructions for Claude in each.